A developer building a website review assistant gives Claude a tool that captures screenshots of pages. When a user pastes a malformed address, the developer wants the model to learn that the capture failed and which address caused it.

The Anthropic TypeScript SDK handles this with `ToolError`, an error class that a tool's `run` function throws to report a failure back to the model. The `run` function is the code inside a tool definition, such as one made with the beta helper `betaZodTool`, that does the work. Import the class from `@anthropic-ai/sdk/resources/beta/messages`:

```typescript
import { betaZodTool } from "@anthropic-ai/sdk/helpers/beta/zod";
import { ToolError } from "@anthropic-ai/sdk/resources/beta/messages";
import { z } from "zod";

const screenshotTool = betaZodTool({
  name: "take_screenshot",
  inputSchema: z.object({ url: z.string() }),
  description: "Take a screenshot of a webpage",
  run: async (input) => {
    if (!isValidUrl(input.url)) {
      throw new ToolError(`Invalid URL: ${input.url}`);
    }
    return await capture(input.url);
  }
});
```

Here `isValidUrl` and `capture` are the developer's own functions.